**Q: Taking a tool away only makes the request shorter. Why did removing one from `tools` wipe my whole Claude prompt cache?**

Length doesn't matter to the cache; identical bytes do. Tools render first, ahead of the system prompt and messages, so adding or removing a top-level tool definition invalidates the tools, system and messages caches together.

The Claude API has a form that avoids this. Leave the top-level list alone and send a `tool_removal` block (or `tool_addition` for a new tool) in a system message after the cached prefix. Enable it with either beta header, `mid-conversation-tool-changes-2026-07-01` or `inline-tools-2026-09-15`. It works on Claude Opus 4.8, 5, 5.5 and 5.6, Fable 5, 5.1 and 5.2, Mythos 5, 5.1 and 5.2, Sonnet 5.5 and 5.6, and Haiku 5.5. Claude Sonnet 5 does not support it.